**Requests, notifications and Multi Round-Trip Requests in MCP**

Requests in the Model Context Protocol (MCP), version `2026-07-28`, go from client to server, and the server responds to them. Notifications are a kind of message that can be used when no response is required. Multi Round-Trip Requests is the pattern through which an MCP server can request input from the client. All of this runs on JSON-RPC 2.0, the RPC protocol underlying MCP.